A developer supporting a wealth firm's tools is reading through Anthropic's Claude for Financial Advisors plugin and wants to know how Claude decides whether the firm's model provider is available in a conversation. He assumed it tries a likely tool name and waits to see whether the call works.

The portfolio-rebalance-review skill rules that approach out. To check for BlackRock Advisor Center, the skill tells Claude to look at its own tool list or run a `ToolSearch` by the platform's name, and never to guess an `mcp__blackrock__*` prefix. `ListConnectors` has a narrower job: Claude uses it only to explain a gap. Of the two status fields, the one to read is `enabledInChat`, not `connected`. This is the same check that Step 1 of the skill uses for a portfolio platform, and its result decides whether Step 3 sources models from Advisor Center.